**MCP servers and Claude Code: what version 2.1.359 added**

MCP, the Model Context Protocol, is an open standard, and MCP servers supply tools that Claude Code can call. The January 5, 2027 release of Claude Code, 2.1.359, touched both how servers reach a session and what they can send.

One route into Claude Code is a command:

```bash
claude mcp add-from-claude-desktop
```

Version 2.1.359 added Windows and Linux support to it.

A second route is tied to Claude Desktop at the organization level. On Amazon Bedrock, Google Cloud, Microsoft Foundry and LLM gateways, the release added the connectors an organization set up in Claude Desktop to Claude Code, on the condition that the two use the same provider account. Those platforms also gained `/desktop` and `claude --desktop`, which need Claude Desktop on the same computer and on that same provider account.

A third route concerns applications that launch Claude Code. The managed setting `allowedMcpConfigFlagServers`, new in this release, applies when `disableSideloadFlags` is set. It permits an app, Xcode being one example, to start Claude Code with an MCP server from an admin's list.

Server authors received a new field as well. A server can put `_meta["anthropic/chart"]` on an MCP text block to pass along data for Claude to chart, and that data is not added to the tool's output. The same version widened where charts appear: in the terminal and VS Code on Bedrock and Vertex AI, and in WSL terminals.